**Who picks a skill served over MCP**

Either the model or the user can choose a skill that a Model Context Protocol (MCP) server offers. The model goes by skill names and descriptions, while a user makes an explicit choice. How those options are presented is up to the host application, so two hosts may surface the same server's skills differently. This freedom exists because the MCP Skills extension (`io.modelcontextprotocol/skills`) prescribes no particular interaction model.